An energy-monitoring dashboard adds charts by letting Claude run analysis on Anthropic's side through the `code_execution` tool. The organization has legacy zero data retention (Legacy ZDR), and the developer expected the Claude API to reject the calls. They went through.

This is expected. Features marked "No" for Legacy ZDR are not blocked unless the feature eligibility table says otherwise. They carry that mark because they are fundamentally stateful: the Batch API stores jobs, the Files API stores files, and code execution runs in persistent containers.

Calling one is a choice to step outside the Legacy ZDR arrangement for that specific data, which then follows the feature's documented retention policy. For the dashboard, container data is retained up to 30 days, so the developer decides deliberately which meter readings to send to that tool.